**Why the chat survives a closed tab**

Closing the browser tab and opening it again does not lose the conversation with the head of research, the agent a participant chats with in Act 1. The reason is location: the Claude Managed Agents session is held at Anthropic rather than in the browser, and replies are streamed from there. Anthropic's Research Desk workshop treats this persistence as a small version of everything that follows, describing the durable event log as "the whole workshop in miniature."